A deployment bot for a small hosting company is a single Go binary. It already opens a session with a local Model Context Protocol (MCP) server, and a long file of hand-made struct conversions turns that server's tools and resources into something the Claude API accepts. The maintainer would like to delete that file.

The Anthropic Go SDK has a subpackage named `mcp` for this purpose. It contains the client-side MCP helpers, which convert MCP types to Claude API types, and it is built on top of the MCP Go SDK. Fetch it with:

```bash
go get github.com/anthropics/anthropic-sdk-go/v2/mcp
```

The subpackage offers `mcp.NewBetaTools(tools, session)` for tools, `mcp.ToMessage(message)` for prompt messages, `mcp.ResourceToBlock(resource)` for content blocks and `mcp.ResourceToFile(resource)` for uploadable file objects.